**Comparison: evidence tools and vendor tools in the Drata plugin for Claude**

The Drata plugin in the Claude marketplace gives Claude tools that act on records in the Drata platform. Two record types, evidence and vendors, have six tools each. The two sets follow a similar pattern but divide their tools differently.

| Action | Evidence | Vendors |
|---|---|---|
| Create | Drata_createEvidence | Drata_createVendor |
| Get | Drata_getEvidence | Drata_getVendor |
| List the main records | Drata_listEvidence | Drata_listVendors |
| List related items | Drata_listEvidenceArtifacts | Drata_listVendorDocuments, Drata_listVendorSecurityReviews |
| Delete | Drata_deleteEvidence, Drata_deleteEvidenceArtifact | Drata_deleteVendor |

**Where they match.** Each set has exactly one create tool and one get tool. Each also has a list tool for the main record type and a delete tool for it.

**Where they differ.** The vendor set has three list tools, since vendor documents and vendor security reviews are each listed by a separate tool. It has a single delete tool, Drata_deleteVendor. The evidence set has only two list tools but two delete tools, because evidence artifacts have their own, Drata_deleteEvidenceArtifact.

**Their place among the get tools.** The plugin has three get tools in total, and two of them appear in the table: Drata_getEvidence and Drata_getVendor. The third, Drata_getCompany, belongs to neither set. The plugin's one lookup tool, Drata_lookupUserIdentity, also falls outside both the evidence and vendor groups.